**Q: If I start lots of Claude Code sessions with --worktree, do I have to clean up each worktree by hand when I'm done?**

Not the clean ones. A worktree is the independent file tree a session gets when you start it like this:

```
claude --worktree feature-auth
```

When that Claude Code session exits, a clean worktree is removed automatically. There is one exception: if you named the session, Claude asks you first. Note that the automatic removal is tied to the worktree being clean at the time the session exits.